**Too many plugins in one Claude Tag Bundle update**

Status `400` is shared by all plugin errors in the Claude Tag API (beta, Claude Enterprise organizations only), and they arise from requests that add a plugin to a Bundle. One cause is size: more than 200 distinct IDs in `plugin_ids` when the request adds a plugin. Trimming the list until it has 200 distinct IDs or fewer resolves that cause, which the API reports as `plugin_limit_exceeded`.